A data analyst installed her team's in-house extension in Claude Desktop from a file that a colleague shared. It was turned off when the company restricted extensions. The Owner has since uploaded that very file and approved it, yet her copy is still off.

This is how the desktop extension allowlist behaves. The allowlist is the set of permitted extensions that Owners and Primary Owners of Team and Enterprise plans manage. An extension that a user installed from a file stays turned off, even if an Owner uploads the same file as a custom extension. Only extensions installed from the in-app registry turn back on by themselves after being allowlisted. Waiting won't help the analyst, so she needs to install the allowlisted copy from the registry.